**Q: I assumed a Claude Enterprise MCP tunnel has exactly one connect token, so rotating it means revoking the old token and then scrambling to deploy the new one. Is that right?**

That assumption is wrong, and the order should be reversed. An MCP tunnel in Claude Enterprise can hold more than one connect token, and it can also hold more than one certificate authority (CA). The old and new credentials can therefore overlap while you switch.

Deploy the new token or CA first. After that, an Owner or Primary Owner opens the tunnel's page from **Organization settings > Tunnels** in claude.ai and picks **Revoke** from the old credential's three-dot menu. The same sequence applies to connect tokens and to CAs.